**Where Claude's channel suggestions in a Slack DM come from**

A member who starts a direct message with Claude in Slack for the first time sees Claude introduce itself and propose several public channels. Every proposed channel has a button labeled **Add to channel**, and one click brings Claude into that channel. Slack's audit log doesn't show the click, so the resulting join has no inviter attached. In Claude Tag, the introduction that carries these suggestions is called the welcome message.